A bioinformatician is asked which of six designed proteins might clump together or come out of solution, and she needs a list of computational checks.

The thresholds reference of Anthropic's binder-gauntlet skill names several developability tools. Spatial aggregation propensity (SAP) and the Developability Index come first. Aggrescan3D 2.0 is structure-based. CamSol, Protein-Sol and NetSolP are sequence-based. TANGO and AGGRESCAN address β-aggregation.

For AGGRESCAN (Conchillo-Solé et al., BMC Bioinformatics 2007) the reference spells out the rule. A hot spot is 5 or more consecutive residues with windowed propensity above threshold and no proline. The window depends on sequence length: 5 for sequences of up to 75 residues and 7 for up to 175. Her 62-residue designs therefore take a window of 5, while her 120-residue design takes a window of 7.